In Claude Enterprise, automating the IP allowlist begins with a request to the primary owner, who is the person that creates the credential. The owner does this in claude.ai, within the organization that holds the list, because the credential touches no other organization's list. A tool that only reads can carry `read:ip_allowlist` or `read:org_audit`, while one that also replaces ranges needs `write:ip_allowlist`. This credential for the beta Admin API feature is called an Enterprise Admin API key.